**Three mistakes to avoid when learning a legal team's calibration**

Reading PRDs in place of launch review docs, treating "we've never blocked this" as if it meant "this is fine," and making up a review framework that the team does not actually follow are three ways an onboarding interview for product counsel can go wrong. A PRD describes a feature, whereas a review doc shows the lawyer's concerns. Claude is warned against all three under the heading "Failure modes" in the cold-start-interview skill, which sets up the product-legal plugin in Anthropic's claude-for-legal repository.